**Organization mismatch as a cause of user profile errors**

An organization mismatch occurs, outside Microsoft Foundry, when a request comes from one organization and the user profile it names was created in another. The `uprof_` ID for the end customer can be perfectly formed and still draw a `400` `invalid_request_error`. Owning both organizations doesn't prevent it; one on the Claude API and one on Claude Platform on AWS count as different. To resolve it, ask your Anthropic account team to have one organization share its user profiles with the other.